The `claims` map and the CEL `condition` are the two tools that an Anthropic federation rule has for matching custom claims in an Okta token, where CEL stands for Common Expression Language. They can be used in place of matching the service app's Client ID. The claims themselves are added to the access token in the **Claims** tab of the Okta authorization server. Custom claims are optional for Claude API Workload Identity Federation.